**Splitting coding-assistant spend among programmers**

A mobile development shop bills clients partly by tooling cost, and each month its programmers guess their share of Claude Code spend in a shared sheet. The numbers never add up.

The cost endpoint of the Usage and Cost Analytics API reports this directly. Filter to the Claude Code product and group by `actor`, the identity that made each request: `products[]=claude_code&group_by[]=actor`. The API is in beta, so the beta header is required.

```bash
curl --globoff "https://api.anthropic.com/v1/organizations/analytics/cost?\
starting_at=2026-09-01T00:00:00Z&\
ending_at=2026-10-01T00:00:00Z&\
products[]=claude_code&\
group_by[]=actor" \
  -H "anthropic-version: 2026-10-21" \
  -H "anthropic-beta: analytics-usage-cost-2026-08-24" \
  -H "x-api-key: $ANTHROPIC_API_KEY"
```

Claude Console organizations send an Admin API credential, and Claude Enterprise organizations send a key with the `read:analytics` scope. Claude Console organizations have a second option, the Claude Code Analytics API, which reports per-user Claude Code activity and estimated cost.